# Meeting minutes: planning end-customer ZDR for Claude on Amazon Bedrock

**Purpose.** Agree on first actions for offering zero data retention (ZDR) to our customers ("end customers") whose Claude requests run through Amazon Bedrock.

**Item 1: scope.** Infrastructure noted that on Amazon Bedrock ZDR applies to a whole AWS account, and that setup is done for each account serving end customers. The same breadth is possible elsewhere: on Claude Models on Google Cloud (Google managed) and Microsoft Foundry, ZDR can cover the whole project or subscription.

**Item 2: current state.** AWS might already have turned on ZDR for some of our accounts. *Action:* ask our Anthropic account team which ones have it. We contact them before accepting any terms regardless, because on any cloud platform they might need to set up access, and we won't treat ZDR as on until they confirm it.

**Item 3: terms.** If the version shown in the Verification Portal is one we already accepted, no second acceptance is needed. *Action:* the admin compares versions.

**Item 4: starting point per account.**
- Accounts with ZDR: skip the opt-in, check which end customers are eligible, move all other traffic to an account without ZDR, then continue at "Check the models and set the retention mode".
- Remaining accounts: begin at "Request access in AWS". One attendee asked whether an account already linked in the Verification Portal is exempt. It is not.

**Item 5: who determines eligibility.** If Anthropic told us that our end customers apply to Anthropic directly, they are eligible only after Anthropic approves them. We would then send each one an enrollment link and check for approval instead of checking eligibility ourselves. *Action:* establish whether we were told this.